At a payments startup, engineers can reach internal servers only by passing through a gateway machine first. A new hire's Claude Desktop connection fails, and she keeps checking the destination server, although the trouble lies earlier on the route.

That gateway is a jump host, an intermediate machine between her computer and the remote one; some setups reach the remote machine through a `ProxyCommand` line in `~/.ssh/config` instead. When Claude Desktop shows `Proxy or jump host didn’t connect` or `Check the proxy or jump host for <host>`, she selects **View details** on the error. It shows the output from the jump host or the `ProxyCommand`.

If that output doesn't reveal the cause, she tries the connection with `ssh` in a terminal on her computer. On Windows she uses PowerShell, because Desktop doesn't use the `ssh` in Git Bash or WSL.